Circleback is a connector listed in the Claude marketplace on claude.com. Its listing carries the short description "Search and access context from meetings" and an "Add to Claude" link. According to the listing, the connector brings context from Circleback into Claude, so that a user can search and access meeting notes, transcripts, calendar events, emails, people, companies, and more.